A recording studio hands session notes to an agent from two places, a PHP booking panel and a Ruby batch job. Each time either one attaches a document to a Claude Managed Agents (beta) session, it also states that the attachment is a file. The studio's developer would like to trim that repetition while upgrading to the SDK versions for API version `2026-10-21`.

Both SDKs allow it. In PHP, the `type` argument of `$client->beta->sessions->resources->add()` defaults to `'file'`, so it can be left out. Code that keeps the argument must pass the string, because only the string is accepted now. `withType()` on the classes that lost their one-value enum has the same string-only rule.

In Ruby SDK v2, the `type:` keyword of `client.beta.sessions.resources.add` has a default too and can be omitted. Content written as PHP arrays or Ruby hashes still needs its own `type`.